**Q: With MCP webhook subscriptions, do I only learn about skipped events the next time I refresh? That could be a while.**

You can learn sooner. In webhook mode of the MCP Events extension (SEP-3415, created 2026-10-05), the client registers an `https` callback URL with `events/subscribe` and refreshes the subscription under a TTL. A gap, meaning that events were skipped, reaches you in one of two places.

The first is the subscribe or refresh response, which carries `truncated`:

```
{id, refreshBefore, cursor:<fresh>, truncated:true, ...}
```

The second covers a gap detected between refreshes. The server POSTs a control envelope so that the client learns of it without waiting for the next refresh:

```json
{"type":"gap","cursor":"<fresh>"}
```

In both, `cursor` is the fresh opaque position that the server reset to.